# Decision Guide: Classifying an Email in the inbox-manager Skill

The inbox-manager skill in Anthropic's Small Business plugin (repository anthropics/knowledge-work-plugins) tells Claude how to recognize emails that look alike but need different treatment. These questions follow its tests.

**Has the money moved yet?** If it has not, the email is a bill. The signs are an invoice number, a due date, an amount owed and payment instructions, and bills go to the `ap-processor` skill. If the email confirms a payment already made, it is a receipt, which is generally handled and filed; a receipt over the owner's threshold is the exception and goes to `ap-processor`. Confusing the two is costly in one direction especially: a bill mistaken for a receipt sits in the archive until it goes past due.

**Whose concern does the message describe?** A sender who lays out their own problem and asks whether the owner can help is making a real inquiry. A sender who describes their own product is making a sales pitch, and pitches are handled without ever being surfaced to the owner. Where the message is genuinely ambiguous, Claude is told to call it an inquiry, since one wasted qualification costs far less than one missed customer.

**Is a time being arranged, or only mentioned?** "Can we do Thursday at 2" opens a scheduling thread. "We finished Thursday" merely names a day and is not scheduling.

**Does the email match no handoff category at all?** Then nothing is passed to another skill. The message stays in inbox-manager and goes through ordinary triage.